Before a design review, a solutions architect for a grocery chain has to explain what work happens once and what work repeats every time a customer sends a message to the store's assistant. The team is building on the shopping agent in Anthropic's commerce-agents repository.

`ShoppingAgent`, in the `shopping_agent_runtime` package, divides the work into two parts. It builds the static prompt and the tool array once. On each turn it then does four things. It prefetches the profile, the cart and the memory facts. It streams the model. It executes tool calls concurrently through `shopping_agent.executor`. It yields events for the host application to render.

The architect's diagram can therefore show the prompt and tools as a one-time step and put the prefetch, streaming, tool execution and events inside the per-message loop. Rendering belongs to the host.